**Could somebody show the top half of a Python callback handler for Sign in with Claude? Just the checks.**

Here, `params` holds the callback's query parameters, and `stored` holds the values that you saved in this browser's session when the sign-in started:

```python
import secrets


def check_callback(stored: dict, params: dict) -> str:
    if not secrets.compare_digest(
        params.get("state", "").encode(), stored["state"].encode()
    ):
        raise ValueError("state does not match")  # redirect to your error page
    if params.get("iss") != "https://identity.anthropic.com/users":
        raise ValueError("iss does not match")  # redirect to your error page
    if "error" in params:  # for example access_denied
        raise PermissionError(params["error"])
    return params["code"]
```

Keep that sequence: `state` first, the issuer `iss` second, `error` third. The handler touches `params["code"]` only after all three pass, since a declined request carries an error instead of a code. Exchange the code right away. This flow is in beta and can change.